Among the products on Claude Marketplace is one filed as AI-powered exposure management and marked as powered by Claude. It belongs to a larger system, the Tenable One Exposure Management Platform, for which it supplies the agentic AI engine. The name of this Claude-powered engine is Tenable Hexa AI.